Bonsai is a plugin listed in the Claude marketplace at claude.com/marketplace/plugins/bonsai. Its tagline reads "CRM, proposals, contracts, time tracking and invoices for freelancers and consultants." CRM here means customer relationship management, the keeping of records about clients and contacts. The marketplace page carries an "Add to Claude" link, a description of the key features with example requests, and a list of the plugin's tools.